# Design note: what the actor means on three Claude compliance activities

Activities in the Claude Compliance API feed (GET `/v1/compliance/activities`) carry an `actor`. A dashboard with a "changed by" column needs type-specific wording, because the actor means different things on different records.

**Policy changes for one GitHub organization.** A `claude_code_approvals_org_policy_updated` activity is the direct case. An admin changed the organization policy setting of Claude Approvals for a single GitHub organization, deciding whether its policy applies or which repository holds it. The row can show the GitHub organization through its numeric ID in `github_account_id` and the outcome through `enabled`, which says whether the policy applies after the update.

**The organization-wide switch.** A `claude_code_approvals_org_settings_updated` activity means Claude Approvals was set to on or off for the entire Claude organization. Three origins are possible:

- A person as actor set the value in the organization's settings.
- A `system_actor` appears when a policy file in one of the organization's repositories turned Claude Approvals on.
- An `anthropic_actor` appears when Anthropic staff turned it off.

The second and third origins happen only where the organization had no saved value, and the dashboard text for those rows can say so.

**Chat renames through a tool.** On `claude_chat_updated`, the field `acted_through` names software known to have made the update on the actor's behalf. With the value `claude_tool`, Claude's built-in tool for renaming chats performed the rename, and the record lists the chat's owner as actor. The column should read "renamed through Claude's tool" and avoid "owner requested", since the value does not show whether the owner asked for or approved the name. The IP address `0.0.0.0` and user agent `UNKNOWN` on these rows are placeholders and should not be presented as real client details.